Content endpoints in the Compliance API expose four kinds of claude.ai data to compliance reviewers in Claude Enterprise organizations: chat content, file uploads, projects and project attachments. They support eDiscovery (electronic discovery) exports, enforcement of data loss prevention (DLP), and responses to account deletions. Sessions in apps such as Cowork and Claude Code fall outside this group. Their transcripts are obtained through the Compliance API's separate session transcript retrieval.